**Missing overnight exports in Claude for Manufacturing**

Claude for Manufacturing's shared guidance, "Absent is not zero, and stale is not current," instructs the plugin's skills to say at the top of the output when last night's export did not land. Only a safety implication goes above that notice. Skills are also told never to silently reuse yesterday's file in place of the missing one. The stated reason is that a production report built on stale data is worse than no production report, because it gets believed and acted on.